**Decision guide: what to do when a Claude Managed Agents session goes idle**

Every `session.status_idle` event in Claude Managed Agents comes with a `stop_reason.type` of `end_turn`, `requires_action`, `retries_exhausted` or `budget_reached`. A client reading the session's event stream picks its next move from that value.

| Stop reason | State of the session | Client's move |
|---|---|---|
| `end_turn` | Completed normally | Break |
| `requires_action` | Waiting on a client-side event | Handle it and keep reading |
| `retries_exhausted` | Terminal failure | Break, then check `sessions.retrieve()` |
| `budget_reached` | Paused at its spend cap | Break, unless the budget will be changed or removed |

**Did the agent finish?** With `end_turn`, the turn ended as expected and the loop can exit.

**Is the agent waiting for you?** `requires_action` is the one value that keeps the loop alive. A tool confirmation or a custom tool result is typically owed, and the agent resumes only if the client provides it.

**Did it fail?** `retries_exhausted` is terminal. Exit the loop, then retrieve the session, because the error state is found there.

**Did it run out of money?** `budget_reached` sits between finished and waiting. The session has not terminated, yet no event sent to it will restart it. The way forward is to change the session's `budget`, usually upward, or to remove it. A client with no plan to do either should consider the session done. To help with that choice, look one event back: a `session.usage` event holding the final cost arrives immediately before this idle event, which shows what the session has spent so far.